# Self-test: which Claude Code version introduced the feature?

Each scenario describes a need. Name the Claude Code feature and the release that added it. On a real machine, this command shows the installed version:

```bash
claude --version
```

1. **A build host has custom temp directory requirements.** Answer: the `CLAUDE_CODE_TMPDIR` environment variable from 2.1.5 (January 12, 2026), which overrode the temp directory used for internal temp files.
2. **A VSCode user wants an approval to last for the session only.** Answer: the clickable destination selector that the VSCode extension gained for permission requests in 2.1.3 (January 9, 2026). Its other choices were this project, all projects and shared with team.
3. **A developer installed through Windows Package Manager.** Answer: 2.1.2 (January 9, 2026), which added winget support with automatic detection and update instructions.
4. **A Bash permission rule needs a wildcard in the middle, as in `Bash(git * main)`.** Answer: 2.1.0 (January 7, 2026), which allowed `*` at any position. `Bash(npm *)` and `Bash(* install)` show the other placements.
5. **An MCP server changes its tools, prompts or resources while connected.** Answer: `list_changed` notifications, supported from 2.1.0, which delivered such updates without reconnection. MCP is the open standard that connects those servers to Claude Code.
6. **A project needs Japanese responses and control over the @-mention file picker.** Answer: two settings from 2.1.0. `language` configured the response language (for example language: "japanese"), and `respectGitignore` in `settings.json` controlled the picker per project.